**`SKILL.md` and component naming rules**

`SKILL.md` files in a plugin uploaded through the Plugins API for Claude Enterprise need valid YAML frontmatter with a `name` and a `description`, and neither value may contain XML tags such as `<example>`. The rule covers skills in `skills/` and in any path the manifest lists under `skills`. Names must be unique among skills, among commands and among agents. A command or agent in a subfolder of `commands/` or `agents/` has that subfolder in its name, unless the manifest names the file or subfolder directly.